Nothing unknown turned up among the certificates and tokens of your Claude Enterprise MCP tunnel, yet your own certificate authority (CA) has been revoked. Expect failed calls for as long as that CA isn't replaced. Before fixing it, consider whether a connect token leaked, and if so, get new connect tokens deployed. After that, the engineer carries out the steps named **If the CA was revoked**.